**Compaction shows an error although backups are configured**

Summarizing a conversation on a model with less context room would mean losing part of that conversation before the summary is written. For this reason, when a compaction request fails in Claude Code, backup models with a smaller context window than the primary model are left out. When none is large enough, the user sees the original error and can try again. The backups in question are the entries of the fallback model chain, configured through the `--fallback-model` flag or the `fallbackModel` setting.